A user of a screenwriting assistant reports that the dialogue flickered while it was typing out. To reproduce the glitch, the developer wants the exact text fragments from that session as a test fixture and goes looking for them in the stored events.

They aren't there. In Claude Managed Agents, incremental text comes from live previews: an `event_start` announces an upcoming event, and `event_delta` events carry pieces of its text. Neither type is ever persisted. They exist only on the live SSE stream, and they appear neither in `GET /v1/sessions/{id}/events` nor in any thread's event history. A client that missed deltas has no way to ask for them again.

History does hold the buffered `agent.message`, the complete and authoritative text. A fixture of real fragments has to be recorded from an open connection that opted in with `event_deltas[]`, while the model is generating.